Saving or closing the wrong editor tab can decide an edit for you in the Claude Code extension for VS Code. The tab in question is the diff shown when Claude requests permission to change a text file, for instance in **Manual** mode. A save may accept the edit unintentionally, while a close may discard your adjustments or reject the edit. The safe procedure is to keep the diff open without saving, then answer in the chat panel with **Yes** (apply, adjustments included) or **No** (reject).